To get the C# language server that supplies code intelligence and diagnostics in Claude Code, the preferred method is a global install through the .NET tool command:

```bash
dotnet tool install --global csharp-ls
```

The package being installed is csharp-ls, and the `--global` flag makes it a global tool. This recommendation comes from the README of csharp-lsp, the plugin in the `/plugins` folder of Anthropic's claude-plugins-official repository.